The `/mnt/memory/<store>/` directories in a self-hosted Claude Managed Agents sandbox (beta) are temporary local copies of the session's attached memory stores. The worker, the process that serves sessions on your host, creates them at the moment it claims a session. It deletes them in two situations: when it finishes with that session, and when you stop the worker gracefully. This cleanup affects the local copies alone, and the memories remain in the store.